Accounts, bills, investments, owners and transactions are the five subjects named in one group of six tools available to Claude through a marketplace connector. Four subjects have one tool each: `open_finance_list_accounts`, `open_finance_list_bills`, `open_finance_list_investments` and `open_finance_list_owners`. Transactions have two, `open_finance_list_transactions` and `open_finance_search_transactions`. This group makes up the open finance tools of Belvo MCP, the connector that lets Claude draw on a user's own financial information when they ask about money.